`metricool-get-started` is the setup skill in the Metricool Social Media Management plugin for Claude, and it takes the user to a first result. It checks the connection, shows which brands and networks are connected, and connects or reconnects a network. The skill also resolves which brand a request means and schedules a first post.